Before a planning meeting, a product manager needs to gather everything he has written about one customer complaint. The mentions are scattered across meeting pages, daily jottings and comments in Roam Research, the outliner-based, networked note-taking tool that he uses.

The Roam Research connector for Claude covers this kind of lookup. Through it, Claude can read and search a user's pages, blocks, daily notes, comments and backlinks, which are the links pointing to a page from elsewhere in the notes. Claude can also run structured queries and queries in the Datalog language across the graph, the connected body of notes. With his work graph connected, the manager can ask Claude to search for the complaint, read the backlinks of the customer's page, and run a query across the whole graph for related entries.